A greenhouse-monitoring company builds its automations in a no-code workflow tool that can send web requests but can't install libraries. One step has to fetch the details of the Claude model that writes the daily crop summaries.

The Claude Models API works over raw HTTP. The address for one model's metadata is `https://api.anthropic.com/v1/models/` with the model ID appended. Two headers go along: `x-api-key`, which holds the API key, and `anthropic-version: 2026-10-21`. For Claude Opus 4.8, the request to recreate in the workflow tool is:

```bash
curl https://api.anthropic.com/v1/models/claude-opus-4-8 \
  -H "x-api-key: $ANTHROPIC_API_KEY" \
  -H "anthropic-version: 2026-10-21"
```

The JSON reply contains `id`, `display_name`, `max_input_tokens`, `max_tokens` and `capabilities`, which later workflow steps can read.